Smart reports are a feature of Claude Enterprise plans that analyzes how a team uses Claude. A report covers four things: the work that is getting done, what that work costs at list price, the places where sessions run into friction, and the repeated patterns that are worth packaging as shared skills. The feature is off by default, so an organization has to turn it on in its settings first.